**Q: Where do I start when evaluating a Claude prompt? Does the first version need to be polished?**

Start by drafting an initial prompt that you want to improve. A simple one is enough, because it serves as the baseline for testing and improvement. This is step 1 of the five-step prompt evaluation workflow in the Claude Academy course "Claude with Google Cloud's Vertex AI". The course's example is a Python f-string template with one input placeholder, `{question}`:

```python
prompt = f"""
Please answer the user's question:

{question}
"""
```

Later steps fill the placeholder with test questions, send the complete prompts to Claude and score the responses with a grader. You won't know whether this draft is effective until it has been evaluated that way.